**Q: For my Claude Code GitLab job on Google Cloud's Agent Platform, I set `GCP_WORKLOAD_IDENTITY_PROVIDER` to the full name starting with `//iam.googleapis.com/`. That's right, isn't it?**

No, remove that prefix. In Claude Code for GitLab CI/CD (beta), this variable holds only the resource name of your Workload Identity Federation provider, in this form:

```text
projects/123456789/locations/global/workloadIdentityPools/my-pool/providers/my-provider
```

The example job adds `//iam.googleapis.com/` itself when it writes its credential configuration file:

```json
"audience": "//iam.googleapis.com/${GCP_WORKLOAD_IDENTITY_PROVIDER}"
```

A value that already begins with the prefix would make it appear twice in `audience`. Start the variable at `projects/` and let the job supply the rest.